**Q: Where's the setting to make Claude speak Spanish with me? I use both my phone and the browser.**

The path differs by platform. For Claude's voice mode on mobile, open Settings > Voice and dictation and tap "Language" under Voice mode.

On the web and in Claude Desktop, go to Settings > Capabilities and find Voice > Spoken language. Some people won't see Voice in that menu; in that case use Settings > General, then Voice > Language.

Spanish is one of the supported voice mode languages. Like every language other than English, it is currently in beta.